An owner may want the month-end close to draw on a tool that Anthropic's small-business plugin doesn't list or that isn't yet connected. The `month-end-prep` skill allows this, since it regards the connectors it names as tested paths and not a limit. A tool added this way behaves as one more optional connector, with the skill's approval gates applying unchanged. To make the link, Claude is directed to offer `build-connector`, which looks in the connector directory, falls back to Zapier, and never hand-builds against a raw API.